A parcel-tracking service has two jobs on Claude Sonnet 4.6. One labels incoming messages with no reasoning step and a tight cap on response length. The other investigates lost shipments with a fixed token allowance for reasoning. Both are moving to Claude Sonnet 5.6.

Thinking is always on in Claude Sonnet 5.6, so the labeling job has to change. Code that ran without thinking, on any starting model, moves to adaptive thinking at `low` effort. Set `output_config.effort` to `low` in the Messages API request and raise the output limit, `max_tokens`.

The investigation job uses a thinking budget, which returns an error on Claude Sonnet 5.6. Replace the budget with an effort level, again through `output_config.effort`, whose default is `medium`. The budget replacement applies to code coming from Claude Sonnet 4.6, Claude Sonnet 4.5, Claude Sonnet 4, or Claude Haiku 4.5.